**Q: The bug went away when I ran Claude Code with a fresh `CLAUDE_CONFIG_DIR` and `--setting-sources user`. How do I find the file that causes it?**

That result places the cause in your user or project configuration. Test the user side first: copy `~/.claude.json` and the files in `~/.claude` into the clean directory, such as `~/claude-clean/config`, one at a time.

If none of them brings the problem back, go to your project directory in the same shell and start Claude Code without `--setting-sources user`, the flag that turned project configuration off. In Bash or Zsh:

```bash
CLAUDE_CONFIG_DIR=~/claude-clean/config claude
```

In PowerShell the variable is still set from the earlier launch, so just run `claude`.